**monday.com on small teams**

monday.com's team learned that small teams move faster when everything is changing at the same time. During the company's agent-first rebuild, six things were in motion together: direction, UX, technology, pricing, the trust model, and the company's own definition of good. In the team's view, layers of stakeholders would lose that much detail, while small teams with clear ownership and fast decision rights stayed close to it.